**Scheduled job frequency limit in Claude Tag**

A scheduled job in Claude Tag is recurring work that you describe to `@Claude` in a Slack channel, together with its schedule. The job can run at most once an hour. If the schedule you ask for runs more often than that, Claude declines it. Schedules such as "every two hours" or "every weekday at 9am Pacific" fit within the limit.